**Running managed agents on AWS, Google Cloud or the Claude API**

Teams that build on AWS have two routes to Anthropic's managed agent feature: Amazon Bedrock and Claude Platform on AWS. Teams on Google Cloud reach it through Claude Models on Google Cloud (Anthropic managed), and it is also offered directly on the Claude API. All four routes are in beta. The feature is called Claude Managed Agents, and the beta header that identifies it is `managed-agents-2026-04-01`.